A release engineer named Ingrid wants Claude to fix lint errors before each commit and to feed results into a build script, with nobody sitting in a chat session.

For automated pipelines, the claude-automation-recommender skill in the claude-code-setup plugin recommends headless mode, in which Claude is run from a command with `claude -p` followed by a prompt. It gives two examples:

```bash
# Pre-commit hook example
claude -p "fix lint errors in src/" --allowedTools Edit,Write

# CI pipeline with structured output
claude -p "<prompt>" --output-format stream-json | your_command
```

The first suits her pre-commit step: it asks for lint fixes in `src/` and passes `--allowedTools Edit,Write` to name the allowed tools. The second suits her CI pipeline: `--output-format stream-json` produces structured output, which is piped into another program. In that line, `<prompt>` and `your_command` are placeholders for her own prompt and script.